Most Claude Admin API calls name a sub-resource first, such as `.users` in the Python SDK or `:users` in the `ant` CLI. Reading the organization's own info skips that step, since the operation sits on the root. Over REST the request is `GET /v1/organizations/me`, and in the CLI it is `ant beta:organization retrieve`, with a space before the verb. In Python SDK releases from August 26, 2026 on, the method is `retrieve()` on `client.beta.organization`.

```bash
ant beta:organization retrieve
```